"Hand-hold, don't interrogate" is a rule in the `onboarding` skill of the Claude for Manufacturing plugin. It gives Claude three instructions. Claude says what each step is for before asking anything in it. Claude reads what the plant can hand over before asking about what it can't. And any question that a document has already answered becomes *confirm or correct*, with the file named so the user can see where the value came from.